Claude's PR Steward reproduces a failing check on a listed bot's pull request by checking out the pull request's branch, and it can run the repository's installs, builds, and tests. On a dependency update, that means the updated dependency's code runs where PR Steward runs. The failing check may even come from a dependency scanner or another tool that blocks packages, because those failures can start PR Steward too. In that case PR Steward might install a version that your CI refused.